**Q: I'm on a Team plan without billing access. I remember `/usage-credits` in Claude Code messaging admins instantly, and a dismissed request locking me out of asking again. Still true?**

Both behaviors belong to older versions. For a Team or Enterprise member without billing access, typing `/usage-credits` in a foreground terminal session can ask you to confirm and then send a request to your organization's admins. Before v2.1.211, Claude Code sent it without that confirmation step.

If you run the command again while the request is waiting on an admin, Claude Code tells you one has already been sent and doesn't send a duplicate. After an admin dismisses your request, running it again sends a new one. Before v2.1.222, a dismissed request also blocked new requests.